**Panel width changes how you move through comments in Claude Docs**

Next to a conversation, the panel holding a Claude Docs doc is usually narrow, so comments shrink to icons in the margin. The same happens with a Wide page width, or when the list of the doc's tabs takes up the room. Step through those icons with Tab and open one with Return. Otherwise, a wider panel puts comments beside the text as a single Tab stop, browsed with the Up and Down arrows and opened with Space or Return. To reply, press Return in the open comment, and to close it, press Escape. Either layout is reached by pressing Escape in the text, then Tab.